A veterinary clinic's scheduling agent passes every integration test after its developer swaps `claude-fable-5-1` for `claude-fable-5-2`, so she plans to ship the old prompts untouched. Passing tests aren't enough, because several Claude Fable 5.2 behaviors appear without any code change.

She should review the carried-over prompts against six of them. Lines asking for less thinking didn't stop Claude Fable 5.2 from thinking at `medium` effort and above in Anthropic's testing. On long, multistep tasks, a turn sometimes ends before the work is done. What a prompt says about who owns the code matters. Long runs of tool calls can pass with little user-facing text. Delegation to subagents depends on the harness and the tasks. Style rules are followed closely, so a hard sentence-length limit can make prose choppy. Anthropic's Prompting Claude Fable 5.2 guide has advice for each behavior.